`ant apply` finds a `claude-lock.json` lockfile, the file where it records resource IDs, in any directory above the one it runs from. In anthropics/claude-quickstarts this has a side effect. Running `ant apply .` from `self-hosted-sandboxes/` would leave the lockfile in that parent directory. Every demo below it would then record its IDs in the parent's lockfile, where the demo's own `start.sh` does not look.